Marcus runs a six-person design agency whose team lives in Slack. He wants the week's money, deals and meetings to show up there, and he isn't sure how to phrase the request. With the Claude for Small Business plugin installed and set up, this prompt starts the /monday-brief skill, which reads connected business tools and writes a one-page summary:

```
Help me build a Monday morning brief every week in Slack. Pull my cash position from QuickBooks, incoming settlements from PayPal, pipeline movement from HubSpot, and what's on my calendar this week. Tell me the three things that need my attention today.
```

The prompt names a destination, pairs each tool with the data wanted from it, and asks for three priorities. The plugin's skills tell Claude to get approval before posting, although Marcus's permission settings also decide whether Claude stops to ask.